# Migration notes: moving a thinking titles integration from the Claude API to Amazon Bedrock

An application on the Claude API shows thinking titles, the short status lines that stream while Claude reasons and name what it is working on. The feature is in beta and needs one beta header, `thinking-display-titles-2026-12-01`. Beta headers open experimental features and new model capabilities that have not yet become part of the standard API. Before the move to AWS, check which destination the traffic will reach, because model coverage differs.

**Destinations with the same coverage.** The Claude API, Amazon Bedrock and Claude Platform on AWS each offer titles in beta through the Messages API, with availability given as "All models".

**The destination that needs a model check.** Amazon Bedrock's `bedrock-runtime` endpoint is treated separately and names its models one by one.

| Group | Models on `bedrock-runtime` | Status |
| --- | --- | --- |
| Fable | Claude Fable 5.2, 5.1, 5 | Beta |
| Mythos | Claude Mythos 5.2, 5.1 | Beta |
| Newer Opus | Claude Opus 5.6, 5.5, 5, 4.8, 4.7 | Beta |
| Newer Sonnet | Claude Sonnet 5.6, 5.5, 5 | Beta |
| Newer Haiku | Claude Haiku 5.5 | Beta |
| Claude 4.6 and earlier | Claude Opus 4.6, Opus 4.5, Sonnet 4.6, Haiku 4.5 | Beta, header might be rejected |

Claude Mythos 5 and Claude Mythos Preview do not appear in that list, so a route that uses either of them has no listed support for titles on `bedrock-runtime`.

The last row needs a fallback. On `bedrock-runtime`, Claude 4.6 and earlier models might answer the titles header with a 400 error. When that happens, drop the header and set `thinking.display` to a value other than `"titles"`. The caveat does not apply to the first five rows.